**Q: I pointed an existing Claude API integration at Claude Mythos Preview and every call now returns a 400 about `thinking.type.disabled`. The same payload works on Claude Opus 5. What's going on?**

Your payload sends `thinking: {"type": "disabled"}`. Claude Opus 5 accepts that value at `high` effort or lower, but Claude Mythos Preview always thinks and refuses it. The response is a 400 `invalid_request_error` with this message:

```text
"thinking.type.disabled" is not supported for this model. Thinking defaults to adaptive mode when not specified; use "thinking.type.enabled" with "budget_tokens" for extended thinking.
```

Delete the `thinking` parameter from requests to Claude Mythos Preview, and the model falls back to adaptive mode. If the goal of `"disabled"` was minimal thinking, lower `output_config.effort` as well.